A default model change in Claude Desktop on third-party (3P) 20.12914.0 or later happens when an administrator puts another model first in `inferenceModels`. It replaces users' earlier picks once, with exceptions for family and for location. When the old and new defaults share a family, such as an upgrade to a newer Sonnet model, anyone who chose an Opus or Haiku model stays on it. Picks in another region or on another gateway route also survive. For example, an `eu.anthropic.` model remains selected after a `global.anthropic.` model becomes the default.